**Q: My team just got Claude Tag and I can't tell where I'm supposed to talk to it. Is there a special place for requests?**

With Claude Tag, Claude sits in your workspace like any teammate, so you pick the place the same way you would for a person. There are three options: a direct message (DM), a private channel or a public channel.

Start by asking who the work is for. If you would message one teammate directly about it, send Claude a DM. If it concerns a specific group, use that group's private channel. If anyone on the team could use the result, post in the public channel where that work happens. When two of these places would both work, go with the public channel.